A film-subtitling company uses Claude Models on Google Cloud (Anthropic managed). Freelancers work on back-catalog titles, while staff handle unreleased films that the freelancers must not be able to open. The team's first idea is a second workspace in the same Google Cloud project.

A second workspace would not block anyone. Identity and access management (IAM) roles are granted on the project and apply to every workspace in it. When people or services must not reach certain resources, those resources belong in a separate Google Cloud project.

The company creates a project for unreleased films and grants roles there only to staff. Each project has its own Anthropic organization, so the account setup has to be repeated in the new project, starting from step 2, which is enabling the services.